**`/phone/metrics/call_logs` in the Zoom Phone Dashboard API**

`/phone/metrics/call_logs` is the root of three GET endpoints in the Dashboard group of the Zoom Phone API. The bare path lists call logs, a path with a call identifier returns call details from the call log, and a path ending in `qos` returns call QoS (quality of service). The parameter is spelled `call_id` for details but `callId` for QoS, as recorded in the Zoom plugin's Phone reference in Anthropic's knowledge-work-plugins repository.

```
GET /phone/metrics/call_logs               listCallLogsMetrics
GET /phone/metrics/call_logs/{call_id}     getCallLogMetricsDetails
GET /phone/metrics/call_logs/{callId}/qos  getCallQoS
```